# Briefing: how a deployment's defined outcome is reported in Terraform

**Subject.** The `user_define_outcome` attribute under `initial_events` in the `anthropic_beta_deployment` data source of the Anthropic Terraform provider (`anthropics/anthropic`, in public beta). A deployment is a configured instance of an agent, and its initial events go to each session right after creation.

**What it contains.** All three fields are read-only.

| Field | Type | Meaning |
|---|---|---|
| `description` | String | What the agent should produce; the task specification |
| `max_iterations` | Number | Eval→revision cycles before giving up |
| `rubric` | Attributes | How to grade the outcome |

**The iteration limit.** The `max_iterations` value defaults to 3 and cannot exceed 20. It counts the cycles of evaluation followed by revision that take place before giving up.

**The rubric.** A rubric is the guidance for grading, and it is either text or a reference to a file. For a file reference, `rubric.file.file_id` is a string with the ID of the rubric file. For text, `rubric.text.content` is a string with the rubric content itself.

**Format of a text rubric.** The value of `rubric.text.content` may be plain text or markdown. The grader treats it as freeform text in either case.

**Full paths.**

```text
initial_events.user_define_outcome.description
initial_events.user_define_outcome.max_iterations
initial_events.user_define_outcome.rubric.file.file_id
initial_events.user_define_outcome.rubric.text.content
```

A reviewer can read these paths as answers to three questions. The first path says what the task is, the second says how many revision cycles are allowed, and the last two say what the grading is based on.